**How long will `claude mcp add --web` sit there? I may not finish the sign-in for a good while, and I don't know if I have to tell it when I'm done.**

You don't have to tell it. While you work in the browser, this Claude Code command keeps checking claude.ai, and it ends on its own as soon as the connector (the MCP server on your claude.ai account) is connected. Hit Enter if you'd like it to check immediately.

It waits for 10 minutes at most. If your sign-in takes longer than that, complete it on claude.ai and then run the same command a second time.

The command needs a claude.ai login, with Claude Code v2.1.330 or later on Pro, Max, or Ultra and v2.1.332 or later on Team or Enterprise.